**Why would a thinking block with no text need special care? There's nothing in it.**

It still belongs to the chain that Claude API preserved thinking verifies, in which each block's signature records the previous thinking block. Replay it whole, including the empty field:

```json
{"type": "thinking", "thinking": "", "signature": "..."}
```

Serializers get this wrong in two ways, with different results. One that skips the empty block altogether can trigger `predecessor_missing` or `predecessor_reordered`, the chain check's failure kinds. One that keeps the block but leaves out its empty `thinking` field gets a 400 instead. Test your serializer for both behaviors, since a rule that omits empty values can act on the block or on the field.